At a railway lost-property office, staff notes become JSON records through Claude Sonnet 5.6. The prompt says to leave the brand empty if none is visible, but the schema insists on a string. Notes about plain umbrellas fail, and an automatic resend fails as well.

A structured-output schema on the Claude API should give every possible reply a place. Wherever the prompt allows a missing value, the schema allows `null`:

```json
"brand": { "type": ["string", "null"] }
```

OpenAPI's `nullable` keyword is no substitute, since Claude Sonnet 5.6 and Claude Opus 5.6 return a 400 for it.

Some inputs still won't fit, such as a note that lacks a required value or describes a case the schema can't express. Resending rarely helps with those. After a `schema_enforcement_failed` stop reason on such a note, the office logs the request or passes it to a clerk.